An operations analyst updates Claude Code, starts a fresh signed-in session and finds that a job he saved weeks earlier isn't running. He wants it back.

Claude Code 2.1.329 changed saved scheduled tasks. In new signed-in sessions, most tasks saved by earlier versions need scheduling again. He has two routes: schedule the task again, or use `--resume` on the task's own session, which still runs it.

How he leaves a session matters as well. In 2.1.329, choosing 'Exit and stop tasks' was changed to end that session's scheduled tasks, so they don't run again when the session is resumed. There is one exception to this: it does not apply if he exits while Claude is responding.